Routine tasks don't always need Claude's most thorough responses, and spending fewer tokens on them preserves two things. One is room in the context window, Claude's working memory for a single chat. The other is the usage limit, the allowance for interacting with Claude before a reset. The setting to turn down in these cases is the effort level, since token use rises with higher effort.